An Owner has to enable it on Team and Enterprise subscriptions, Opus 5 needs provisioning for it on the Anthropic Console, and conditions apply to it on both the Anthropic-managed and the Google-managed Google Cloud offerings. Users on Microsoft Foundry, Claude Platform on AWS, or Amazon Bedrock cannot get it at all. The Claude Code CLI capability that follows this pattern is fast mode.